**Briefing for operations teams: account management through Subtotal: For Brands**

*What it is.* Subtotal: For Brands is a plugin for Claude. Beyond answering questions about shared retail purchases, it handles a set of administrative jobs on a brand's Subtotal account.

*Access.* A Subtotal account with an active plan is required. The person connecting signs in with Subtotal dashboard credentials and then picks the team to connect.

*Retailers.* The plugin lists the retailers enabled for the account and gives the Subtotal Link URL for each. Subtotal Link is where those retailers appear. A user can turn a retailer on or off and control who sees it there.

*Other things it manages.* Product groups, Link tokens, webhooks, flows and team invites can all be managed from Claude, and a connection can be disconnected. The plugin's tools include the following:

| Area | Tools |
|---|---|
| Product groups | `create_product_group`, `delete_product_group` |
| Link tokens | `create_link_token` |
| Webhooks | `create_webhook`, `delete_webhook` |
| Flows | `create_flow` |
| Team invites | `invite_team_member` |
| Connections | `disconnect_connection`, `delete_simulated_connection` |

*Looking at detail.* A connection's activity history shows when it was created, activated or disconnected, and by whom. A single purchase can also be opened to reveal its items, their prices and their quantities.